A data engineer pairs with a pipeline-debugging agent on Claude Opus 5.5. Most turns follow quickly, but roughly one in ten waits on a slow job. The stored context should survive those waits as cheaply as possible.

One option is the 1-hour prompt cache. The other is the 5-minute cache plus keep-alive requests, which refresh it and are sent with `max_tokens: 1`. In Anthropic's triage-job measurement on Claude Opus 5.5, covering `medium` and `high` effort, keep-alives cost 8% to 18% less than the 1-hour setting with 5% and 10% of turns paused.

The result reversed with a pause before every turn. Keep-alives then cost 4% to 6% more at 6 minutes, 9% to 10% more at 20 minutes, and 56% to 58% more at 45 minutes.

Occasional waits like this engineer's favor keep-alives. If every turn starts waiting 6 minutes or more, the 1-hour setting fits better.